Before approving a new integration for her team, Amara, an engineering manager at a travel company, wants to see which actions could change things: what can be created, launched, removed, or given access.

The Control Plane plugin on the Claude marketplace publishes its tool names, and she can sort them. Those that create, deploy, or delete resources include:

```
build_image
deploy_app
deploy_sandbox
create_workload
create_gvc
create_domain
add_database
create_app_files_upload_link
delete_resource
```

A second group concerns access and security:

```
create_identity
create_policy
create_secret
allow_workload_access
```

Among these, `delete_resource` is the one whose name signals removal. Although `create_secret` is listed, the Control Plane listing says secret values are generated by Control Plane or entered in the Control Plane Console, never in the chat.